Did round 2 get faster, cheaper, better, or some mix of the three? During an eval hill-climb of a Claude app, a single line answers this. It holds the test and train scores for quality; s/turn, out toks and tool calls for performance; and `$/run` with spend for cost. The round number and a one-line note on what changed sit beside those values. Such lines, one per round and starting from the baseline as round 0, form the `/claude-api hillclimb` status table.